A travel planner turns a customer's bookings into a day-by-day itinerary with a single Claude API call. Occasionally the result contradicts itself: day two ends in Lisbon while day three starts with breakfast in Porto, with no journey between them.

Iterative refinement fits here. In this technique, Claude's output becomes the input of a follow-up prompt that asks it to verify or expand on its previous statements. Doing so can catch and correct inconsistencies, and Anthropic lists it among the advanced ways to reduce hallucinations (incorrect or context-inconsistent text). The planner's second prompt could be:

```text
<bookings>
{{BOOKINGS}}
</bookings>
<itinerary>
{{PREVIOUS_OUTPUT}}
</itinerary>

Verify each statement in the itinerary against the bookings and correct any inconsistencies.
```

Here `{{PREVIOUS_OUTPUT}}` is the text of the first reply. A further follow-up could ask Claude to expand on a vague step, such as how the traveler gets to Porto.